Grace administers Claude Code for an engineering department. The helper that her central configuration uses for policy needs a region value, and she had told each engineer to put that variable into their personal settings file. After an update, the helper no longer sees it.

The helper is the `policyHelper` in managed settings, the settings an organization controls. Claude Code 2.1.323 (November 12, 2026) changed it to no longer take environment variables from user settings files or from files passed with `--settings`.

Two places remain for what it needs: the `env` of the managed settings, or the shell that launches Claude Code. Grace can move the value into managed `env`, or set it before launch, shown here with her helper's own variable name:

```bash
export TEAM_REGION=emea
claude
```

Copies left in user or `--settings` files won't reach the `policyHelper`.